**My plan is to match redacted versions back to files by their path or content hash. Workable?**

Neither field survives, so that plan fails. When you redact a memory version in a Claude Managed Agents memory store (public beta), four fields are cleared: `content`, `content_sha256`, `content_size_bytes` and `path`. A memory version is the immutable snapshot recorded for each change to a memory, and redaction removes its file name and hash together with the text. Every other field on the version stays, which preserves the audit trail of the actor and the timestamps. You can still see who acted and when, but the version no longer tells you the path, the size or the hash.